**Q: I keep seeing "dynamic workflow" mentioned around Claude Code. What is it, and do I need to write code for it?**

You don't write it yourself. A dynamic workflow in Claude Code is a JavaScript script that orchestrates many subagents at once, a subagent being a worker that Claude spawns. You describe the task and Claude writes the script for it. A runtime then executes that script in the background, so your session stays responsive while the agents work.

Dynamic workflows are available on all paid plans, with Anthropic API access, and on Amazon Bedrock, Google Cloud's Agent Platform, and Microsoft Foundry. On the Pro plan, turn them on first from the Dynamic workflows row in `/config`.